The quoting assistant at a print shop calls Claude through Amazon Bedrock (bedrock-runtime). Staff are tired of retyping paper stocks and finishing preferences for repeat jobs. Before adding notes that last between chats, the developer opens a ticket titled "Move off bedrock-runtime first?"

No move is required for this. The Claude memory tool stores information in files under `/memories` that persist across conversations, and Amazon Bedrock (bedrock-runtime) supports it on the same terms as Amazon Bedrock and Claude Platform on AWS. On all three, the tool is Available through the Messages API for all models, with stable status.

The ticket can cover the handler instead. Because the tool is client-side, Claude only requests file operations; the print shop's application runs them against its own storage and replies with `tool_result` blocks. The handler must validate every path so that requests cannot escape `/memories`.